Eddie AI, the Claude marketplace plugin that builds edits from interview footage, offers two ways to get the result out, according to its listing. A user can export the timeline to an editing program, with Premiere, DaVinci Resolve and Final Cut Pro as the three named destinations. The alternative is to render the edit as an MP4 video file.